**The role a session takes when none is named (Amazon Bedrock)**

Suppose a create-session request for a Claude Managed Agents agent on Amazon Bedrock leaves the role out. The session can then take an IAM role from your account that was stored on the agent at creation. That stored role does not restrict anything: a create-session request may name another role. Nor should it be mistaken for the sandbox's execution role, which it is not. The field that holds it in the beta Create Agent request is `execution_identity`.